A release engineer worries that her team will upgrade one module of a live application only to have a colleague's commit bring back old code the following day. Anthropic's forward deployed engineers address this case in "How to prepare for AI-driven code modernization projects" (September 2026). It applies to an uplift, a same-stack version bump, done in place on the live codebase while development continues. They report having seen three practices work. The codebase is split into logical partitions from the leaves inward. One partition at a time is frozen and modernized. CI/CD is gated so that new commits cannot undo a partition once it has been modernized. The article's prerequisites for this include an agreed code-freeze policy and a communication plan for active developers covering freezes and new compatibility requirements.